An indie record label's catalog server shows released albums to anyone and upcoming ones only to signed-in callers. Its press-kit agent connects, returns tidy answers, and never finds next month's single. Nothing looks broken, so the developer suspects the search logic.

The addresses deserve a look first. Claude Managed Agents chooses a vault credential for an MCP (Model Context Protocol) server by matching the server's URL against each credential's `mcp_server_url`. When none matches, it does not skip the server: the connection is attempted anyway, with no authentication. A server like this one, which accepts anonymous callers, then serves its public view.

Compare the `url` in the agent's `mcp_servers` entry with the credential's `mcp_server_url`. Host casing, an explicit default port and a trailing slash are harmless, while a different path, subdomain or non-default port breaks the match. Also confirm that the vault was listed in `vault_ids` at session creation.